**Q: Minimal Linux box, no GNOME Keyring, no KWallet. Can I still save an API key in Claude Desktop, and is it encrypted?**

You can save it, but it isn't encrypted. Claude Desktop on third-party (3P) encrypts an API key saved in the in-app configuration window with the operating system's secure storage, which on Linux means GNOME Keyring or KWallet. On a device with no secure storage that the app can use, such as yours, the key stays unencrypted in the `configLibrary/` files. The app tells you so: the configuration window shows **This key is saved unencrypted on this computer.** under the key.